Priya maintains an MCP (Model Context Protocol) server and works on two machines, one with an amd64 processor and one with an arm64 processor. She wants to try out her server in a browser on both, starting from a container instead of a local install.

The MCP Inspector ships as a container image on GitHub Container Registry. The image is named `ghcr.io/modelcontextprotocol/inspector` and is built for both `linux/amd64` and `linux/arm64`, so one command serves both of her machines:

```bash
docker run --rm -p 127.0.0.1:6274:6274 ghcr.io/modelcontextprotocol/inspector
```

Port `6274` carries the Inspector's web UI. Priya keeps the `127.0.0.1:` prefix in the `-p` option, which publishes the port on loopback only. Without that prefix the port would be published on every interface of her host.